**`web_fetch` versus `WebFetch`, and tools disabled mid-conversation**

Writing `web_fetch` in a third-party (3P) Claude Desktop configuration triggered a warning pointing to `WebFetch`, and the same check caught tool names spelled with hyphens. Users in an open Cowork or Chat conversation could also be affected when device management added a `WebFetch` entry or a bare `Bash` entry, since those now reached existing conversations. Both behaviors belonged to the `disabledBuiltinTools` setting as of v2.37337.1, released 2026-10-13.